`budget`, when given to a Claude Managed Agents session at creation, puts a gate in front of each model request. At that gate the platform compares the session's consumed list cost, meaning its tracked cumulative cost, with the cap. If the cap has been reached, the thread about to make the request is paused. The session then goes idle with `stop_reason: budget_reached`. It is not terminated and it does not keep spending past the gate; raising or removing the budget lets the paused work continue.